**The active profile is last in PHP SDK v1's lookup**

The active profile on disk is the one that the `active_config` file names, or `default` otherwise. In Anthropic PHP SDK v1 (Claude API version `2026-10-21`), `new Client()` without a credential reaches it last, after `ANTHROPIC_API_KEY`, `ANTHROPIC_AUTH_TOKEN`, the profile named by `ANTHROPIC_PROFILE`, and the workload identity federation variables. Earlier versions ranked it above the federation variables. If `ANTHROPIC_PROFILE` points to a missing or invalid profile, v1 throws `Anthropic\Core\Exceptions\AnthropicException` instead of skipping it as before.